**Somebody said that features like Claude reasoning mid-loop between tool calls are excluded from HIPAA readiness. Is that right?**

No, that's mistaken for this feature. Reasoning between tool calls is called interleaved thinking on Claude Platform, and its HIPAA status is eligible. The applicable endpoint is `/v1/messages`, and it is the only endpoint named for that status. HIPAA readiness is listed separately from zero data retention: interleaved thinking is eligible for both, but the zero data retention status carries a note that restrictions apply to Covered Models, while the HIPAA status is given simply as eligible.